"Open data-quality items" is the last of the six Flags in the portfolio-rebalance-review drift-analysis template of Anthropic's Claude for Financial Advisors plugin. It lists valuation, timing or reconciliation concerns that a reviewer should know about before relying on the numbers in the household's drift analysis. When there are no such concerns, the entry reads "none identified".